`--dry-run`, `--yes`, and `-i` change how Claude Code's `claude purge` command, which deletes one project's stored state, handles its deletion plan. `--dry-run` prints the plan, with each matching item and the reason it is included, and deletes nothing. `--yes` skips the confirmation prompt, which suits scripts. `-i` steps through the plan one item at a time.

```bash
claude purge ~/work/my-repo --dry-run
```